**Q: I've run scRNA-seq for years and don't want to drop it or change tissue. Is there a de-risking option in the Bio-Research plugin's risk assessment skill that leaves my main method in place?**

Look at Strategy 5, "Add Complementary Approaches". It asks whether a parallel approach can be added that de-risks the main assumption, so the existing method continues and a second one runs beside it. The example in Anthropic's Bio-Research plugin is close to your case: add spatial transcriptomics to scRNA-seq (single-cell RNA sequencing). According to the skill, the addition provides biogeographic context and validates the existence of a cell type earlier. Like the other four mitigation strategies, it targets assumptions scored 4 or 5 on the skill's 1-5 risk scale.